**I'm adding error handling around rotating organization webhook signing secrets with the Claude API. Is there a specific error code to watch for, and where in the body would I find it?**

One code is listed specifically for `POST /v1/organizations/webhooks/{webhook_endpoint_id}/regenerate_signing_secret`: `sandbox_egress_restricted`, which arrives with HTTP status 403. Read it from `error.details.error_code` in the response body.

Your handler should not stop there, since this beta call can also return the Claude API's general HTTP errors, like any other method. Handle `404` as well. That status appears when the `anthropic-beta: webhooks-2026-10-07` header is missing, or when Anthropic has not yet turned on organization webhook endpoints for your organization.